REVIEW.md in anthropics/anthropic-sdk-ruby, the Anthropic SDK for Ruby, tells reviewers not to report a missing runtime check of an API response, a missing runtime type check of input the caller's types cover, or missing client-side validation. Reviewers also shouldn't suggest one as an idiom or for robustness. There are two exceptions: a value that decides a security or permission question, and reading into an error body that may not be an object, where that read would otherwise throw, though the fields it reads still pass through as-is.